At Lena's cleaning company, the crew's work period closes on the 31st but the money goes out on the 4th. She needs to know which month the books should show it in.

The payroll-prep skill in Anthropic's Small Business plugin covers this pay period that straddles month end. It tells Claude not to post the whole entry to the period end date just because that is when the work happened. Claude is to ask once whether the business accrues, that is, records wages as they are earned, and to post cash to the pay date. If the business accrues, Claude splits the wages. If it does not, Claude is told not to invent accrual entries for books that have never had them.

The skill warns that a wrong guess either understates the month's labor cost or lands the cash in the wrong period.